A marketing lead at a small outdoor-gear company has a written brief for a brand film and wants to know whether a tool built on Claude could carry it through to a finished video. She browses the Claude Marketplace on claude.com and looks under agents and products.

There she finds OpenArt, listed as an "AI video agent" that is "Powered by Claude." The listing sums up its purpose in one line: "Plan and produce ads, series and brand films, from brief to final video." That line covers her case, since a brand film is one of the three kinds of work it names, and the span it describes runs from the brief she already has to the final video she needs. The listing is at https://claude.com/marketplace/agents-products/openart.